When Office slows down or fails while Claude for M365 is working, an administrator may want to know whether an add-in consumed excessive processor time or hit an error while running. Office has a named event for each case: "Add-in used too much CPU" covers the first, and "Add-in encountered runtime error" covers the second. Both belong to the Office Telemetry Log on Windows, which captures nothing until `EnableLogging` is on.